A plan line such as `+ ./agents/summarizer.md  create` says what will happen but omits the fields involved. A more detailed view lists every new Claude API resource's fields and compares each updated resource field by field. When you are at a terminal and may approve afterward, reach it by answering `d` (details) to the approval question. When you only want to look and have nothing modified, run `ant apply` (`ant` CLI 1.30.0 or later) with `--dry-run`, which exits after printing.